**Q: What options does the agent-sdk-workshop guided demo pass to the Claude Agent SDK when every toggle is off? I'd like to see the bare starting point.**

Open `agent.py` and find the `build_options()` function. With all three toggles in `config.py` set to `False`, it returns this Python configuration:

```python
ClaudeAgentOptions(
    model="claude-sonnet-4-6",
    system_prompt=BASE_SYSTEM_PROMPT,
    mcp_servers={},
    allowed_tools=[],
    agents=None,
    hooks=None,
    permission_mode="bypassPermissions",
)
```

It amounts to a model, `claude-sonnet-4-6`, and a system prompt held in the demo's `BASE_SYSTEM_PROMPT`. The `mcp_servers` dictionary and the `allowed_tools` list are both empty, while `agents` and `hooks` are `None`. The `permission_mode` option is set to `"bypassPermissions"`. This is the demo's Stage 0, called basic chat, and later stages fill in options that are empty here.